Deployments and deployment runs are the two parts of scheduled deployments in Claude Managed Agents (beta), the feature that runs an agent on a recurring cron schedule. It supports pausing as well as auto-pause, and it has its own deployment budgets. SDK calls under `client.beta.deployments.*` and `client.beta.deployment_runs.*` carry the `managed-agents-2026-04-01` beta header automatically.